A tutor has a number line split into fourths and a question asking which point is at 3/4. She wants the picture described in words but fears the description will solve the problem.

The `k12-check-for-understanding` skill in Anthropic's anthropics/k12-teacher-skills repository requires a figure's description to leave the item's work undone. Claude first names the one thing the item asks the student to do, such as counting the parts or identifying the coin. It then writes the text so that a student working from it alone still has to do that thing.

On her number line, "points A, B, C and D, one on each mark after 0" leaves the counting to the student, while "Point C is 3 jumps from 0" does it for them. When the question is what a coin is worth, "a small silver coin with a ridged edge" leaves recognition to the student, and "a dime" does not.